To read CRM (customer relationship management) records, Claude has paired tools for six kinds of item: activities (`getActivity`, `getActivities`), deals (`getDeal`, `getDeals`), notes (`getNote`, `getNotes`), organisations (`getOrganization`, `getOrganizations`), people (`getPerson`, `getPersons`) and stages (`getStage`, `getStages`). A thirteenth tool, `getLeadConversionStatus`, covers the status of a lead conversion. Together they make up the retrieval tools listed for the Pipedrive connector in the Claude marketplace.